**Porting from the OpenAI Agents SDK to the Claude Agent SDK: more code or less?**

It depends on which part of the app you look at. Most ports end up with more boilerplate per tool and less boilerplate everywhere else.

The extra code per tool comes from how tools are defined. In the Claude Agent SDK, tool definitions are explicit: you declare each tool's schema yourself instead of relying on type-hint introspection, where a framework reads your Python function's annotations to work out the schema. The other difference to plan for is control flow. With the Claude Agent SDK, the agent loop is yours to drive from your own code.